An IT administrator at a logistics company maintains a small script, installed on every engineer's laptop, that fetches credentials for Claude Code. It breaks from time to time, and she would like engineers to use the same company login that they already use for everything else.

Claude Code 2.1.347 (December 14, 2026) added company sign-in through device management, which removes the need for that script. She sets two values in managed settings, the Claude Code settings that administrators control:

- `inferenceIdpOidc`
- `ANTHROPIC_BASE_URL`

With both set, people sign in through the company's identity provider, the service that handles company logins, and no `apiKeyHelper` script is involved. Because the feature arrived in 2.1.347, she can have engineers run `claude --version` to check their installed version before she retires the old script.